Nadia develops a study helper for a language school. She has two working LlamaIndex query engines and wants Claude to choose between them, so she needs some way to tell it in plain words what each one is good for.

`QueryEngineTool.from_defaults` wraps a query engine as a tool and attaches a `description` of its use. The Claude Cookbook notebook "RouterQuery engine" (March 1, 2024) does this in Python for both of its engines, as with the vector one:

```python
from llama_index.core.tools.query_engine import QueryEngineTool

vector_tool = QueryEngineTool.from_defaults(
    query_engine=vector_query_engine,
    description="Useful for retrieving specific context from Paul Graham essay on What I Worked On.",
)
```

Its summary tool is described as useful for summarization questions. When the `RouterQueryEngine`, running on Claude Opus 5.5, received a request for a summary, the logged reason cited that description. Nadia writes one distinct description per engine.